**What each employee needs before using a company's private plugin catalog**

Read access to the private git repository and credentials already saved on the machine are the requirements for each person in a company-wide Claude Code plugin rollout. Claude Code runs `git` with interactive prompts turned off, so the credentials have to be in place beforehand. Someone has to communicate those requirements, distribute the `/plugin marketplace add` command that matches the host, and keep the catalog in a repository readable only by the company. Those duties fall to the marketplace owner.